**`system_char_delta` in Claude Code status line JSON**

`system_char_delta` is the change in the system prompt's length, measured in characters. Claude Code adds it to the `prompt_cache.last_miss_cause` object when the cause of the most recent prompt cache miss is `system_prompt_changed`. The object is part of the session JSON that a status line script reads from stdin, and it requires Claude Code v2.1.260 or later. Because the count accompanies that one cause, a fallback keeps the script working for other causes.

```bash
input=$(cat)
DELTA=$(echo "$input" | jq -r '.prompt_cache.last_miss_cause.system_char_delta // empty')
```